Hana advises two retail clients that both run models on Google Cloud's Agent Platform. Staff at the first have Google accounts, while staff at the second log in through a different identity provider. She wonders whether one Claude Desktop recipe covers both.

Each needs its own **Credential kind** on the **Connection** page of the Enterprise Admin Console, the Anthropic-hosted console for Claude Desktop 3P configuration.

For Google accounts, she chooses **Interactive sign-in** and enters a **Google OAuth client ID** and **Google OAuth client secret**, taken from the client's own Desktop-app OAuth client. That client secret, in the Google sign-in settings, is the exception to the console's refusal to save secrets it recognizes.

For another identity provider, she chooses **Workforce Identity** and fills in **Workforce Identity audience** and **Workforce Identity IdP (OIDC)**.